**Q: Single-turn QA eval, but the product is a long-running agent. Problem?**

It's a mismatch in what the eval-audit-and-sweep skill's audit checklist calls the *shape* of the interaction. According to that checklist, from Anthropic's "Picking the Right Model" workshop, a single-turn question-answering eval will not capture gains or regressions that only appear in long multi-turn or agentic settings. The mismatch also runs the other way: an agentic eval will not isolate single-step reasoning quality. The checklist therefore has Claude check that the eval's interaction shape matches the intended use case, and state any obvious divergence upfront so readers know how far the results carry over.